# Troubleshooting MCP Tasks on the Client

MCP Tasks is the Model Context Protocol extension that lets a server return a task ID for long-running work, which the client then polls.

## The client polls forever and no result arrives

Look at the status in the `tasks/get` response. A task reports `working`, `input_required`, `completed`, `failed` or `cancelled`, and a loop that checks only for `completed` mishandles three of these values.

If the status is `input_required`, the server is waiting on the client. The same `tasks/get` response includes an `inputRequests` map holding elicitations (requests for user input, such as a confirmation) or other server requests. Present them, then send the answers as `inputResponses` through `tasks/update`. Do not wait for the server to send a separate message or open another connection, because this exchange requires neither a second connection nor unsolicited server-to-client messages.

If the status is `failed` or `cancelled`, the task is terminal and its state will not change. Polling with the `taskId` should continue until any terminal state is reached, and responses for terminal states carry the final result or error.

## The status stays at `working` with no detail

Status messages give visibility into progress, but they are optional. A `working` status with no message still means that the operation is in progress, so keep calling `tasks/get`.

## Slow calls never come back as tasks

Check both halves of capability negotiation. The client has to list `io.modelcontextprotocol/tasks` in its per-request capabilities, and the server advertises that same extension in its `server/discover` capabilities. When both are in place, an ordinary result is still valid, since the server decides for each request whether to create a task.